Mei, a technical writer, added an automatic tidy-up step to her documentation team's Claude Code plugin. She asked Claude to edit a Markdown file, watched the conversation, and saw no trace of the step. Her first assumption was that she had set it up wrong.

Silence is the expected result of success here. Her step is a `PostToolUse` hook, an action that Claude Code runs automatically after a tool such as `Write` or `Edit` is used. A `PostToolUse` hook that exits 0 shows nothing in the transcript, so an empty transcript doesn't prove that the hook failed to run.

There are two ways to confirm it. Mei can use Claude Code's debug logging, or she can look at what the script itself changes. For a formatter such as `scripts/format.sh`, she opens the file that Claude just edited and checks whether it has been tidied.